A job posting for a role in Bogotá illustrates how feedback changed Anthropic's nonprofit skills. A global organization that had tested all of them reported that the first version assumed a small US charity, whereas the following version took Colombia's context into account. Speed of response also impressed a member of Anthropic's design partner circle, Best Friends, which said Anthropic quickly translated feedback into practical improvements. Both accounts are testimonials for Claude for Nonprofits.